An engineer at a game studio changed the default access level for a whole collection of internal tools, and one plugin ignored the change. Months earlier, someone had set an organization-wide value directly on that plugin.

In the Claude Enterprise Plugins API, an organization-owned plugin with its own organization-wide installation setting stops following its marketplace's default. The fix is to delete that setting, using a key with the `write:plugins` scope:

```
DELETE /v1/organizations/plugins/{plugin_id}/installation_settings/organization
```

With `organization` as the target, the plugin's own organization-wide setting is removed and the plugin inherits the marketplace default again. The field `organization_installation_preference_inherited` becomes `true`, and the plugin follows later changes to the default. Settings held by individual groups are unaffected, so any special rule for the studio's art team stays in place.